Matching one tool, either of two tools, or everything calls for three different patterns in a Claude Code plugin's hook configuration, and the advanced example in the plugin-structure skill of Anthropic's claude-plugins-official repository shows all three. For one tool it writes `"matcher": "Bash"`. For a choice between the Write and Edit tools it joins their names with a pipe, as `"matcher": "Write|Edit"`. On the `Stop` and `SessionStart` events it uses the catch-all `"matcher": ".*"`. These values come from the `hooks/hooks.json` of the `enterprise-devops` example plugin.